"Do I only need to send back the tool call and its answer?" asks a developer wiring Claude into a public library's catalog search. His code runs the book lookup, then rebuilds the conversation from the patron's question, the tool request and the results, leaving out the reasoning that Claude produced first.

With thinking turned on in the Claude API, that rebuild is incomplete. The request that carries a `tool_result` has as its input every block from the first turn, followed by the `tool_result`. In order, that is the tools configuration, the user message, the thinking block, the text response, the tool use request and the tool result. The thinking block has to be returned with the tool results it corresponds to. He should append Claude's whole first-turn output to `messages`, with the thinking block unmodified and its signature included, and then add the lookup results.